New project is the button that starts a Claude project, a place for reused files and instructions. Open Projects, click New project, and give the project a name. If a Project coordinator switch is visible, make sure it is off, because the project can be shared with a team only that way. Click Create project, then add the files and the project's instructions. An HR team would add its handbook and templates at this step and start later HR chats in the project.